After months of tuning prompts for text summaries, a data scientist at a retail chain is asked to have Claude examine photos of store shelves. Her first attempts, single short questions, give uneven answers, and she assumes pictures demand a new set of skills.

Her existing skills carry over. The Claude Academy course on Claude with Google Cloud's Vertex AI teaches that accuracy in image analysis improves dramatically with the same prompt engineering techniques used for text. There are three:

- Provide detailed guidelines and analysis steps.
- Use one-shot or multi-shot examples, meaning one or several worked examples placed in the prompt.
- Break complex tasks into smaller steps.

For the shelf photos, she can list what to inspect and in what order, include an example photo with its correct answer, and split a broad question into parts such as locating the shelf, then identifying products, then noting gaps.